Epiq Discover is a listing in the Claude marketplace, found at claude.com/marketplace/plugins/epiq-discover. It supplies Claude with tools for the Epiq Discover eDiscovery platform, and the listing page offers an "Add to Claude" option. The tools reach areas of the platform such as projects, Data Hub files, search, reports, documents and productions, with each call running as the authenticated user.